First place in the `/claude-api build-eval` ordering of eval input sources goes to production transcripts or logs, which give the highest-fidelity inputs for a Claude-powered app. The workflow asks where they are kept (Datadog, a database, S3 or a logging endpoint, for example) and whether a sample can be pulled. Their ranking is conditional: the app's owner must be comfortable using them, and retention policies and PII limits must permit it.